A fintech developer has a pipeline that generates standalone valuation spreadsheets, and a client once received one with broken cells. She wants to know what step should stand between building the file and handing it over.

The dcf-model skill in Anthropic's anthropics/financial-services repository makes recalculation mandatory. After creating or modifying the Excel model, it tells Claude to recalculate all formulas with the `recalc.py` script from the `xlsx` skill:

```bash
python recalc.py [path_to_excel_file] [timeout_seconds]
```

The skill's example passes a file name and a timeout of 30 seconds:

```bash
python recalc.py AAPL_DCF_Model_2025-10-12.xlsx 30
```

If the script reports errors, Claude is to fix all of them and re-run it until the status is "success", and only then deliver the model. This applies to standalone .xlsx files; inside Excel with Office JS, the skill says no separate recalculation step is needed because Excel calculates natively.